Retry-on-failure code has piled up in a museum's cataloguing assistant. Whenever a helper agent pauses, the app approves everything in the pending list, catches the occasional 400 error, and tries again.

A different trigger avoids the error. In Claude Managed Agents (beta, header `managed-agents-2026-04-01`), a subagent's `session.thread_status_idle` event can reach the primary stream (the session-level stream) ahead of the tool-call events named in `stop_reason.event_ids`, and confirming a call that hasn't arrived yet can return 400. Instead of answering from that list, wait for each call's own event on the primary stream and answer it when its `evaluated_permission` value is `ask`. With `event` as the call's event, in the Python SDK:

```python
if event.evaluated_permission == "ask":
    client.beta.sessions.events.send(
        session.id,
        events=[
            {
                "type": "user.tool_confirmation",
                "tool_use_id": event.id,
                "result": "allow",
            }
        ],
    )
```

The field is `evaluatedPermission` in Java and PHP, and `EvaluatedPermission` in C# and Go.